A translator at a publishing house asks the help desk how much Claude learns about where she is, and whether she can opt out on her own. Her employer deploys Claude Desktop on 3P, the app in third-party mode.

The managed-configuration key behind this is `locationMetadataEnabled` ("Location metadata"), a boolean available since version 20.10192.0. It allows Claude to use coarse location metadata, which means the time zone. Claude is given no city or region whether the key is on or off.

The key is on unless an administrator sets it to `false`. While it is on, the translator can turn it off for herself in **Settings → Privacy**. If the administrator sets `false`, users can't turn it on.